A finance director at a logistics firm is open to letting managers ask an AI assistant about margins, but he has one question first: will the answers rest on the numbers the company has already approved?

The Qlik listing in the Claude Marketplace speaks to this. It describes Qlik MCP, the connection between Claude and a Qlik Cloud tenant, this way: "Qlik MCP combines Claude's reasoning with Qlik's analytics engine so decisions are grounded in your organization's approved data." By the listing's account, there are two contributors. Claude supplies the reasoning, Qlik supplies the analytics engine, and the pairing is meant to keep decisions tied to the organization's approved data. Since his firm uses Qlik Cloud, he can try it from claude.com/marketplace/plugins/qlik by choosing "Add to Claude."